**Q: How do I decide merge or no-merge at the end of `/claude-api hillclimb`?**

Look at the test split, meaning the held-out cases you didn't read while iterating on your Claude-powered app. Report the test score at baseline and the test score at the winning round, put a confidence interval on each, and give the delta between them. That delta is the result of the hill-climb.

Then check it against noise. If the two confidence intervals overlap, or a paired test over the cases isn't significant, the delta is within noise of zero. In that situation the report says so plainly and recommends not merging. Gains on the train split don't change that recommendation, since they are supporting detail rather than the claim.